The hookify plugin's configure command ends by having Claude confirm what it changed. After editing the rule files, Claude shows a summary that sorts rules under Enabled, Disabled and Unchanged, as in the command's example:

```
## Hookify Rules Updated

**Enabled:**
- warn-console-log

**Disabled:**
- warn-dangerous-rm

**Unchanged:**
- require-tests

Changes apply immediately - no restart needed
```